**Can a `thinking_delta` event really arrive in a redacted thinking block?**

*I assemble Claude API content blocks from stream events myself. After enabling the token count beta, my code tried to append thinking text to a `redacted_thinking` block and failed. I thought those arrived complete.*

The block does arrive whole in `content_block_start`, but an estimated token count can follow it. With the `thinking-token-count-2026-05-13` beta header, `thinking_delta` events that carry `estimated_tokens` can show up within `redacted_thinking` blocks. The API can return such a block when part of the reasoning is redacted for safety. It holds encrypted data and has no text field, so there is nothing to append to.

Check the block's type before appending. For a redacted block, add any non-null estimate to your counter and leave the block's contents as they are.